**I'm halfway through a Claude Code session in my terminal and want it to stop acting on its own. Do I need to quit and restart?**

No restart is needed. Press `Shift+Tab` in the Claude Code CLI to cycle permission modes while the session runs. If you're in `auto`, the first press moves you to `default`, the config name for Manual mode, where Claude asks before most edits and shell commands. Further presses go from `default` to `acceptEdits`, then to `plan` where it's available.

The cycle skips `plan` in sessions where `/plan` opens a sidebar, so its absence there is expected. Check the status bar after each press to see the active mode, such as `⏸ manual mode on` or `⏵⏵ accept edits on`.